Ines wrote a small wrapper script for her beekeeping-supplies shop so that its agent could query a shipping-rates service. The script reads the API key from a file inside the sandbox, and she would prefer that the key never be there at all.

On self-hosted Claude Managed Agents, an environment variable credential does this job. The sandbox gets a placeholder in place of the secret, and the agent's commands use it when they call the service. As a request leaves, the `cma-egress` egress gateway, a proxy between sandboxes and the internet, swaps in the real value for the hosts that the credential lists.

The gateway must be on, or the server doesn't accept the credential. The credential's `networking` must have the type `limited`, each host in `allowed_hosts` must appear in the server's `egress.allowed_hostnames`, and `injection_location` must be `{"header": true}`.